**I figured I'd have to paste GitHub's signing keys into Anthropic and update them whenever GitHub rotates. Is that how Claude API federation with GitHub Actions works?**

There is no need for that. GitHub makes its OIDC discovery document and its JWKS (the set of public keys for its signed tokens) publicly available, so the federation issuer you register for Workload Identity Federation should use discovery mode:

```json
{
  "name": "github-actions",
  "issuer_url": "https://token.actions.githubusercontent.com",
  "jwks": { "type": "discovery" }
}
```

With `jwks.type` set to `discovery`, Anthropic picks up new keys automatically when GitHub rotates them. The `issuer_url` is GitHub's hosted issuer, the same value that appears in the `iss` claim of each token. Enter these values in the Claude Console's Connect workload wizard, or send them to the Admin API.